**Q: A colleague mentioned "altitude, depth and range" from the Claude course for scientists. What do those words mean?**

They are the three ways that AI Fluency for Scientists, a beta course on Claude Academy, suggests asking Claude for a more ambitious version of an idea.

- **Altitude** asks what larger outcome the work is really for, and what going after that outcome directly would look like.
- **Depth** asks for the most thorough version, done as the best person in the world would do it.
- **Range** asks which other fields' methods would change what is possible.

The terms come from lesson 32, "Think more ambitiously: level up your ideas," where you request one version of your experiment for each.